**Letting the SDK handle routing between workspace and organization URLs**

Automatic routing spares your code from deciding whether a call belongs on the workspace URL or the `claudeOrganization` URL of Claude Models on Google Cloud (Anthropic managed). The beta SDK client makes that choice per request under two conditions: it is the latest version, and you have not supplied a base URL. It assembles the address from your project, location and workspace ID. To keep this behavior, pass no base URL at client creation and leave `ANTHROPIC_GOOGLE_CLOUD_BASE_URL` unset.